**Briefing: existing content and new apps in the Omni Analytics plugin**

**What it is.** The Claude marketplace carries a plugin named Omni Analytics, with an "Add to Claude" link on its page. People use it to put questions about their business to Omni's semantic model.

**What users can do.** The plugin's description names four kinds of activity:

1. Asking questions about the business.
2. Exploring content that the user's team has already built.
3. Building new dashboards and custom apps.
4. Setting up schedules and routines.

The second activity concerns work that exists already, and the third concerns work that is still to be made. Two groups of the plugin's tools have names that fall on either side of that line.

**Tools named for content and documents.** This group has four members: `searchContent`, `listDocuments`, `listDocumentQueries` and `getFolder`. One name refers to content, two refer to documents, and one refers to a folder.

**Tools named for apps and drafts.** Five tools belong here: `getApp`, `getAppDraft`, `patchApp`, `putApp` and `publishDraft`. Four of the five names contain "App" and two contain "Draft". The tool `getAppDraft` is the one that contains both words, while `publishDraft` is the only one without "App".

**Share of the total.** These nine tools are part of a list of 24 that Omni Analytics provides in Claude.